`include_archived`, `include_default` and `max_items` are three optional arguments of the `anthropic_workspaces` data source in the Anthropic Terraform provider. The Boolean `include_archived` sets whether archived Workspaces appear in the response. The Boolean `include_default` does the same for the organization's default Workspace. `max_items` is a Number giving the maximum count of items to fetch, and when it is unset or 0, all items are fetched.

```hcl
data "anthropic_workspaces" "example" {
  include_archived = true
  include_default  = true
  max_items        = 0
}
```